A developer adapting a firm's setup flow is tempted to reword the demo question and attach it to an existing conversation. She checks the rules first.

The CAIS onboarding rules in Anthropic's Claude for Financial Advisors plugin fix both the wording and the call. Once CAIS is connected, they tell Claude to put this question to CAISey, CAIS's assistant, word for word:

> What is an interval fund, and how do its repurchase windows work?

The question goes through the `ask_caisey` tool with no `session_id`. The reason for omitting `session_id` is that the question then opens a thread of its own. Both of the developer's changes would therefore depart from the rules: the text stays exactly as written, and no existing session is passed.